**A case fails, is re-run, and passes: what gets recorded?**

Some eval harnesses for Claude API applications run an entire test case again after it fails. That produces more than one grade for the same case, so the harness has to settle which one stands. By default, a first failure followed by a later pass is recorded as a fail, and this rule is called strict. Usage accounting covers all of the attempts: a case that ran twice contributes the usage of both runs.